**Deciding whether a Claude Code tool call may become a task**

Before your Model Context Protocol (MCP) server turns a long-running `tools/call` from Claude Code into a task, look at that specific request. On a protocol revision 2026-07-28 connection, client capabilities arrive at `params._meta["io.modelcontextprotocol/clientCapabilities"]`, and a call that can become a task lists `"io.modelcontextprotocol/tasks": {}` under `extensions`. Return a task only if that entry is present, and always include a `taskId` and a valid `status`. Missing any one of these three makes the call fail with the tool error `Unsupported result type 'task' for tools/call`.